**Troubleshooting: a Claude API stream goes silent during a large tool call**

**Symptom.** A streamed request produces no tool input for minutes while Claude calls a user-defined tool that takes a file body, a code block or a document. Calls with small inputs such as `{"location": "Paris"}` show no delay.

**Cause.** Tool input reaches the client as `input_json_delta` events. By default the Claude API buffers each tool-input parameter and validates it before emitting any of those events for it. Nothing arrives until the whole parameter has been generated, and for a 20K-token parameter that is a multi-minute silent gap.

**Fix.** Add `eager_input_streaming: true` to the definition of the tool. It is a top-level field of the tool, next to `name`, `description` and `input_schema`:

```json
{
  "name": "write_file",
  "description": "Write text to a file",
  "eager_input_streaming": true,
  "input_schema": {
    "type": "object",
    "properties": {
      "path": {"type": "string"},
      "contents": {"type": "string", "description": "Full file contents"}
    },
    "required": ["path", "contents"]
  }
}
```

Buffering is now off for `write_file`. The first fragment shows up immediately, the rest stream as they are generated, and the fragments are longer. Because the setting is per tool, any other tool with large inputs needs the field too. Turning off buffering also gives up the API's validation of the parameter, so the client must be able to handle invalid JSON.

**If the input still arrives in one piece.** Check whether the tool also sets `strict: true`. On Claude Opus 5.6 and Claude Sonnet 5.6 such a tool is still checked even with eager input streaming on, and its input can arrive all at once at the end.